**Q: "Works on my machine" problem here! Our marketplace plugin runs perfectly for me, but coworkers say it's broken. Same repo, same plugin. Since mine works, the repo must be fine, right?**

Your working copy doesn't prove that. If the repository stores one of the plugin's files in Git Large File Storage (LFS), Claude Desktop on 3P installs a placeholder instead of the file. However, a device that fetched the marketplace with Claude Desktop 20.12914.0 or earlier can still have the full file. The plugin can therefore work for you and fail for other users.

Check the repository itself: on the git host's website, open the branch or commit that you use and look for `filter=lfs` in the `.gitattributes` files.